**We upgraded our Zoom Phone endpoints and events, and now the data pipeline is broken. Where would you look first?**

Start with field mapping. According to the fast decision tree in the Zoom Phone preflight runbook, a data pipeline that breaks after an endpoint or event upgrade points to missing v2/v3 field mapping. The runbook is part of the partner-built Zoom plugin in Anthropic's knowledge-work-plugins repository. Its migration step lists the related preparations: a field-mapping adapter should exist for the old and new payload shapes, and webhook consumers should be ready for `call_element` event names and fields. Check whether your pipeline has that adapter and whether your consumers handle those names.